The Claude Message Batches API, which runs Messages API requests asynchronously, rules out four settings on any request in a batch: `stream`, `speed`, `fallbacks` and `max_tokens: 0`. The last one concerns a value, since a batch request can set `max_tokens` to a number such as 16000 but not to zero. In the Anthropic Java SDK the restriction applies even where the builder has a method for the setting, so the builder's method list is no guide to what a batch permits.